**Should I be calling `JSON.parse` on each `partial_json` chunk that Claude streams for a tool call?**

There's no need. With `eager_input_streaming: true` on a tool, the TypeScript stream delivers `input_json_delta` events while the arguments are still being generated, and `event.delta.partial_json` is just a fragment, useful for display. The SDK parses the input itself once the tool's content block closes. After that, the tool runner (`client.beta.messages.toolRunner`, beta) checks a `betaZodTool` input against its Zod schema and never calls `run()` when the check fails.

Three limits apply. A JSON-Schema tool made with `betaTool()` is not validated at runtime, so validate inside its `run`. JSON that cannot be parsed at all rejects the `for await` loop. A truncated input may also still satisfy the schema, so check `stop_reason` too.